The creation of an artifact in Claude is recorded in the compliance activity feed that the Claude API serves at `GET /v1/compliance/activities`. The entry identifies the new artifact with a tagged ID that looks like "claude_artifact_01HX...", stored in the `claude_artifact_id` field. To pick out these creation events among other activities, look for the type `claude_artifact_created`, which corresponds to the `ClaudeArtifactCreated` object in the response.